**Exact nesting of the tracing content mode on an Anthropic TypeScript client**

*Content mode for OTel spans, `@anthropic-ai/sdk`. Key path?*

The path is `openTelemetry`, then `traces`, then `contentMode`. In the Anthropic TypeScript SDK the OpenTelemetry content mode sits inside a `traces` object, which in turn belongs to the `openTelemetry` option of the constructor:

```typescript
import Anthropic from "@anthropic-ai/sdk";

const client = new Anthropic({
  openTelemetry: { traces: { contentMode: "content" } },
});
```

The middle level is the one to watch, since `contentMode` is two objects deep. If you also pass a tracer provider, `tracerProvider` goes beside `traces` as a sibling key, directly under `openTelemetry`, while `contentMode` stays inside `traces`.